**`disableAllHooks` and the Claude Code status line**

`disableAllHooks` is a Claude Code setting that also affects the status line, the script-driven bar at the bottom of the interface. If its value is `true` outside managed settings after settings precedence applies, Claude Code runs only a `statusLine` that comes from managed settings. With no managed `statusLine`, the status line is disabled. To re-enable it, remove the setting, or set it to `false` in the file that sets it.